**`external_key_id` is write-once**

An Anthropic Workspace's `external_key_id`, the ID of its customer-managed encryption key (CMEK) configuration, is a write-once field. After a key is attached to a Workspace, it cannot be detached or replaced. Key material can still be rotated: the underlying key is rotated on the cloud KMS, and the `external_key_id` stays the same. The field is visible through the `anthropic_workspace` data source in the Anthropic Terraform provider.